**Check both ends before moving a level between runner pools**

Moving a Slack channel or workspace to different self-hosted runners through the Claude Tag API (beta, Claude Enterprise organizations only) depends on the destination and the starting point. The destination has to be open to every member. The starting point can't be a pool limited to some members, known as a restricted pool, even if the new pool is open to all. Failing either condition brings a `400`. When both hold, the request writes the pool's `ccpool_` ID to `environment_id`.